**When a previewed event never arrives**

An error or an interrupt can end a model request early in a Managed Agents session, and no final event is then produced. This matters to a client that set `event_deltas[]` on the Claude API's beta Stream Events endpoint and is showing previews, the `event_start` and `event_delta` messages sent while an event is in progress. A client waiting for the completed event would not receive one. The preview is closed instead by the terminal `span.model_request_end` event of that model request.